# Troubleshooting a Design Drift Review in Claude Cowork

A drift review has Claude compare shipped screens and open pull requests (PRs) with a design system and report where they depart from it. These entries cover problems you may meet.

**The report includes items that already comply.** Say what to leave out. A line such as "Skip anything that already matches" limits the report to work that needs doing.

**Nobody can tell what to fix first.** Ask Claude to rate the severity of each finding, so triage knows what belongs in this sprint.

**A category goes unchecked.** Spell out the checklist in the prompt: tokens, components, spacing and interaction patterns.

**You want findings grounded in your actual tokens.** Put the tokens file and component inventory in the working folder, where Claude reads them and does not rely on memory.

**The report doesn't sound like your team.** Drop an example you like into the folder. Claude follows its structure and voice.

**You don't know where to begin reviewing the draft.** Add "flag anything you're not confident about" to the prompt and start with the flagged items.

**You keep reattaching the design system source.** For regular design QA, create a project from the working folder, and the source stays attached.

**The Design plugin isn't available.** Where an admin manages plugins and hasn't made it available yet, skip it. The review prompt runs without the plugin.

**A scheduled check can't reach your local folder.** A scheduled task, such as a review of PRs labeled "ui" on weekdays at 10am and 4pm, can use a folder on your computer only while the computer is on and awake and the Claude desktop app is open.